The JSON-RPC `id` on requests to an SDK MCP server changed type twice in the Claude Agent SDK for TypeScript. Version 0.3.326 switched this request identifier from a number to a string. Version 0.3.327 switched it back to a number. That second release also reverted a fix from 0.3.326, which had addressed a tool result from an SDK MCP server being lost, or delivered to another call, after a reconnect.